**Q: I assumed I need to put `mcp-tunnels-2026-06-22` in the `betas` list myself, or the tunnels data source won't send the right beta header. Is that right?**

No, that value is sent for you. The `anthropic_beta_tunnels` data source in the Anthropic Terraform provider (`anthropics/anthropic`, in public beta) always includes `mcp-tunnels-2026-06-22` in the `anthropic-beta` header.

The data source's optional `betas` argument, a List of String, is additive. Whatever you list there is sent in addition to `mcp-tunnels-2026-06-22` and in addition to the `betas` configured on the provider itself. So the header draws on three places: the always-sent tunnels value, the provider's `betas`, and the data source's `betas`. Leave the argument out if you have no further values to send.